**Turning on IPv6 in the Claude Desktop workspace VM**

IPv6 in Claude Desktop's workspace virtual machine became a managed setting with the release of 2026-09-10, v1.52386.0. The value is a boolean. Non-MDM users and Bootstrap configurations write it in JSON at `workspace.vmIpv6Enabled`, a path without the word "cowork". The MDM key does carry that prefix: administrators deploying by plist or registry look for `coworkVmIpv6Enabled`.